An internal tool at an online marketplace uploads the team's replies to review cases. Its shared upload helper encrypts every object with the marketplace's general-purpose KMS key.

In an Enterprise Frontier Safeguards (EFS) bucket, that helper would make the replies unreadable to Anthropic, which cannot read a response encrypted under a different KMS key. Responses belong under `review-responses/` and use the bucket's default encryption, so the tool drops its key override for these uploads.

The identity doing the writing needs, in its own IAM policy and in addition to the permissions for reading review files:

- `s3:PutObject` on `review-responses/*`
- `kms:GenerateDataKey` and `kms:Decrypt` on the bucket's key

The roles that the EFS CloudFormation stack creates for Anthropic include the ability to read cases and responses, but none of them can write, change or delete a response.